**`doctor` on Docker Compose**

On Docker Compose, `doctor` handles the first step of tracing a failed Claude Enterprise MCP tunnel request: checking the tunnel client's connection to Anthropic. The command is part of the troubleshooting case "The tunnel client never connects". Whatever result it reports, follow the case listed for that result, and do so even when it passes. Helm installs check pod readiness for this step instead. Research preview tunnels must run release 3.0.0 or later for these instructions to apply.